**I figured the assets table is fixed once the agent reads the code. Did the owner interview in the Cookbook vulnerability recipe touch it?**

Yes, the table changed. In the sample run of the Claude Cookbook vulnerability detection agent (April 22, 2026, Claude Agent SDK with `claude-opus-4-7`), the owner explained that the `canary` test program runs unsandboxed as the invoking user on attacker-controlled files.

The refined threat model then added two high-sensitivity assets. One was the invoking user's account, including the home directory, SSH keys, browser profile and cloud tokens. The other was host integrity, meaning user-writable persistence locations such as crontab, `~/.bashrc` and `~/.config/systemd/user`. The input file was marked low sensitivity as data but identified as the primary attack vector.